`output_config.format` is one of three replacements for assistant message prefill on the Claude API. The other two are system prompt instructions and structured outputs, the latter only on models that support that feature. A replacement is needed for Claude 4.6 and later models and for Claude Mythos Preview, since they answer a prefilled last assistant message with a 400 `invalid_request_error`. Whichever option shapes the output, the prefilled assistant turn must be removed so that a user message closes the conversation.